**`allowedDomains` and `deniedDomains` in the TypeScript Agent SDK**

`allowedDomains` and `deniedDomains` are string arrays in `SandboxNetworkConfig`, the `network` part of the TypeScript Agent SDK's `sandbox` option, and both default to `[]`. The first lists domain names that sandboxed processes can access without approval. The second lists names they cannot access and takes precedence over the first. The built-in sandbox proxy enforces `allowedDomains` by the requested hostname. By default it doesn't terminate or inspect TLS traffic, so techniques such as domain fronting can potentially bypass the list.

```typescript
sandbox: {
  enabled: true,
  network: { allowedDomains: ["example.com"], deniedDomains: ["example.org"] }
}
```